**How to Review a Generated Lesson Packet Against the k12-teacher-skills Rubrics**

These steps draw on the Pedagogy (P), Rigor (R) and Output/Formatting (O) criteria that Learning Commons and Anthropic published in the k12-teacher-skills repository. They cover a selection of the criteria, not the whole set.

1. **Compare the lesson with the teacher's curriculum.** The P criteria commit to curriculum coherence, meaning that the skills should help teachers work inside their adopted curriculum. If the teacher uses a high-quality instructional material (HQIM), confirm that the output follows that curriculum's design logic.

2. **Read what the plan says about struggle.** Look for points of difficulty: the patterns, the reasons they arise, and a teacher move for each. Only naming "misconceptions", a word that implies incorrect beliefs, is too narrow for the P criteria. A generic line such as "some students may struggle" fails.

3. **Open the student pages.** The student agency check in the R bucket needs at least one open-ended or reflective prompt, so a handout made entirely of guided or structured practice falls short.

4. **Inspect the artifact.** O criteria cover file structure, length, the separation of teacher-facing and student-facing content, universal design features and teacher rationale notes. The reasoning is practical: excess length, confusing formatting or absent student materials limit the real-world utility of even a pedagogically strong plan.

5. **Find the non-negotiables.** Under the O criterion "designed for teacher adaptation", teacher-facing outputs should state explicitly which elements are non-negotiable (curriculum sequence, grade-level demand, discourse structure) and explain why. Teachers who want to adapt the lesson then have a principled basis for knowing what to preserve.